**Dates after now: commitment or clock problem**

A due, promised or delivery date in the future is simply a commitment. A created, last-modified or transaction date after the run time is different, since it shows a clock running ahead or data seeded with future dates, and every `as_of` value from that source becomes untrustworthy. Claude for Manufacturing treats this as a critical freshness finding, named per source in the banner with the latest offending timestamp. No age or "data as of" is given, and those dates are not used for a window. The data-consolidate skill keeps the rows and marks them `future_timestamp`.